The sole developer of a scheduling tool noticed that people arriving from Claude often stopped at her registration form. She wanted to know where in her setup she could offer them a faster way in.

The place is her plugin's MCP server. Since the beta of Sign in with Claude launched on December 16, 2026, plugin developers can add Claude as a sign-in option from that server, so users register or log in with their Claude account. A plugin connects Claude to an app or tool, and Claude can suggest one just when a user needs it. Anthropic's stated reason for the option is that, for someone new to a product, the sign-up step is often where potential users fall off. Offering Claude as a choice is meant to make that step simpler.